**Geographic tools of the Anthropic Economic Index plugin**

The Anthropic Economic Index plugin, which gives Claude read-only access to a public dataset on Claude usage, has five geographic tools. Countries are handled by `econ_index_list_countries` and `econ_index_get_usage_by_country`. Subregions have a matching pair, `econ_index_list_subregions` and `econ_index_get_usage_by_subregion`. The fifth tool, `econ_index_compare_regions`, is for regional comparisons.